A developer runs a help desk bot for a furniture retailer, written in Java. Every request repeats the same long block of return policies and assembly notes, passed with `.system(String)`, and she can find no place on that call to mark the text as reusable.

Prompt caching on the Claude API fits this case, but in the Claude Java SDK the plain `.system(String)` overload cannot carry cache control. The system message has to be a list of `TextBlockParam` objects, passed through `.systemOfTextBlockParams(...)`, with a `CacheControlEphemeral` marker attached to the block:

```java
import com.anthropic.models.messages.TextBlockParam;
import com.anthropic.models.messages.CacheControlEphemeral;

.systemOfTextBlockParams(List.of(
    TextBlockParam.builder()
        .text(longSystemPrompt)
        .cacheControl(CacheControlEphemeral.builder().build())
        .build()))
```

This call goes on `MessageCreateParams.builder()` in place of her `.system(...)` line, and `longSystemPrompt` holds the policy text.